**What does Anthropic mean when it calls Claude Cowork's top uses "connective"?**

The word describes the two largest categories in Anthropic's May 2026 sample of Claude Cowork sessions: business process and operations, and content creation and copywriting. Together they made up roughly half of usage, and Anthropic called them "overwhelmingly connective in nature." It gave three illustrations. Spreadsheets pull disparate data points into a context where they can be read, compared and tracked. Decks convey an idea or decision to a broader audience whose members have varying levels of context. Onboarding checklists help a new hire tap into institutional knowledge.